`NOT_CONFIGURED` is a Zoom Apps SDK error code meaning that `config()` has not been called yet. The Zoom plugin's troubleshooting guide, in Anthropic's `knowledge-work-plugins` repository, gives the fix as calling `config()` before any other SDK method. Its diagnostic workflow sends a "not configured" message in the JavaScript console to the same remedy.

```javascript
const config = await zoomSdk.config({...});
```